**How does the MCP Inspector decide where secrets go? Do the web UI and the CLI follow different rules?**

The order is identical for every MCP Inspector client:

1. `MCP_INSPECTOR_SECRET_STORE`, when it is set to `keyring`, `file` or `memory`. That value picks the store outright, and nothing is probed.
2. The operating system's keychain, if a probe manages to reach it.
3. A fallback store, which the Inspector announces on stderr.

Only the timing differs. Each process chooses a single store, once, the first time it needs one. For the web backend that moment is startup, while the CLI and the terminal UI (TUI) choose on first use.